Most runs of a wedding-planning agent finish unattended, but now and then one stops partway through and sits there. The developer's workaround is to restart the job. On the stalled run, the last Claude Managed Agents tool-use event includes:

```json
{
  "evaluated_permission": "ask",
  "evaluation": {
    "type": "auto",
    "evaluated_permission": { "type": "ask", "reason_code": "indeterminate" }
  }
}
```

The tool is under the `auto` permission policy, where the server evaluates each call. This combination means that the server reached no determination and paused the call for approval, exactly as under `always_ask`. The call has been neither run nor denied.

The app should show the pending call to whoever can decide, then reply with a confirmation that references the event:

```json
{ "type": "user.tool_confirmation", "tool_use_id": "sevt_abc123", "result": "allow" }
```

To refuse, it sends `"result": "deny"`, optionally with a `deny_message` that the agent receives as the rejected tool result.